Anton administers the build pipelines of a games studio. The pipelines already receive identity tokens from the studio's OIDC (OpenID Connect) provider, and he wants the Ruby jobs that call Claude to authenticate with those tokens, each job aimed at its own workspace.

Workload Identity Federation is the match. The Anthropic Ruby SDK client added it in version 1.37.0, released on 2026-05-04, together with interactive OAuth and auth profiles. That release also added support for setting headers through the environment.

Choosing the workspace came one day later: version 1.38.0 (2026-05-05) allowed targeting a workspace for the OIDC federation token exchange. Version 1.37.0 alone gives Anton federation without that targeting, so his pipelines should use 1.38.0 or later.